Quality that keeps improving with nobody updating the knowledge base by hand is a result claimed by Eric Liu, a Notion product manager. The mechanism he described to Anthropic includes ordinary praise from users: remarks such as "this is a great PDF" or "this is a great prototype" go into the skills that shape how an agent works. He was speaking about the Claude agents that Notion offers on Claude Managed Agents.